**Q: Force Microsoft 365 sign-in through the browser in Claude Desktop 3P, skipping Company Portal. Possible?**

It is. Set `microsoftAuthBroker` to `disabled`. Claude Desktop v1.19367.0 (2026-07-07) added that key for third-party (3P) deployments, and the `disabled` value forces browser-based Microsoft 365 sign-in instead of the native broker, meaning Company Portal or the Windows account broker. The one setting therefore covers both native routes. Don't confuse it with `inferenceFoundryAuthFlow`, added in the same release, which chooses how Microsoft Entra ID sign-in for Azure AI Foundry runs; `microsoftAuthBroker` is the one for Microsoft 365 sign-in.